Before wiping his laptop, a freelance developer named Idris wants to copy over the preferences he picked from Claude Code's menu during the past year. He backs up `~/.claude/settings.json` and then wonders whether that one file holds everything.

It may not. When he changes an option in the Claude Code `/config` menu, Claude Code saves it to one of three places:

* Most options go to `~/.claude/settings.json`, the user settings file in his home directory.
* The output style goes to `.claude/settings.local.json`, the project local file inside the project.
* The global config options go to `~/.claude.json`.

To keep all his menu choices, Idris should also copy `~/.claude.json` and the `.claude/settings.local.json` file of each project where he chose an output style. `~/.claude.json` and `~/.claude/settings.json` are two separate files despite their similar names.